**I assumed auto-fix in Claude Code could only be switched on from the web UI. Do I really have to leave my terminal?**

You don't. With the pull request's branch checked out, run this in Claude Code:

```text
/autofix-pr
```

In one step, Claude Code detects the open PR using `gh`, spawns a cloud session, and turns on auto-fix, so Claude begins responding to CI failures and review comments on that PR. The repository needs the Claude GitHub App installed, and the request fails if PR Steward is watching the pull request. Claude's replies to review threads post from your GitHub account and can trigger `issue_comment` automation, so review those workflows before running the command.